# Refactoring: deleting a hand-written retry loop around the Anthropic Python SDK

A legacy module wraps every Claude API call in a `for attempt in range(3)` loop with a `time.sleep()` between tries. Most of that code duplicates work that the Anthropic Python SDK does by default.

**Which failures are retried.** The SDK repeats a request after a connection error, a timeout, or a response with status 408 Request Timeout, 409 Conflict, 429 Too Many Requests or any 5xx server error. When the response carries an `x-should-retry` header, whose value is `true` or `false`, that header decides and the status is not consulted.

**How many tries, and how far apart.** The default is one initial try and up to two retries, so at most three attempts. The pause before a retry lasts as long as the `retry-after` header specifies. Without that header, the SDK falls back to a short exponential backoff.

**What a timeout looks like.** A request that runs out of time raises `APITimeoutError`. Because timeouts are on the retry list, such a request is sent twice more under the default settings.

After the refactoring, the number of retries is a single option, `max_retries`, whose default is 2:

```python
from anthropic import Anthropic

client = Anthropic()

# More retries for this one call
message = client.with_options(max_retries=5).messages.create(
    max_tokens=1024,
    messages=[{"role": "user", "content": "Hello, Claude"}],
    model="claude-opus-5-6",
)
```

A team that prefers to keep its own loop can switch the SDK's retries off for every request by building the client as `Anthropic(max_retries=0)`.